One compromised agent can do widespread damage if the tools it uses have no proper controls, which is why Anthropic's Zero Trust for AI Agents guide counts tool access among the highest-risk surfaces in agentic deployments. Its response combines allow-listing of tools, restrictions on their capabilities, validation of their parameters, execution inside a sandbox and escalation for approval. Together these form Phase 5 of the guide's agent implementation workflow, securing tool access.